Not every message Claude reads in a Claude Code session was typed by you. At moments such as the session starting, or a hook handing back text, Claude Code itself, acting as the harness that surrounds the model, places extra context into the conversation next to what you wrote. These inserted messages are called system reminders, and sending them is Claude Code's job, not the user's.